**We linked a newly acquired organization to our parent last week. Does its Claude usage count only from the link date onward?**

Its earlier usage counts too. A parent-level report from the beta Usage and Cost Analytics API, made with a `read:analytics` key created at the parent level, covers whichever organizations are children at the moment you send the request. Query a range that predates the link, and the new child's usage for that range is in the result.

Departures work the opposite way. Once an organization leaves the parent, all of its usage drops out of the reports, including usage from its time as a member. A separate exclusion applies to child organizations with HIPAA readiness enabled: they're left out, and the response gives no sign of it.